**Why Claude Code prefers PowerShell over Bash on some Windows machines**

A Windows user who sees Claude Code favor PowerShell rather than Bash is seeing a change from May 1, 2026. Release 2.1.126 also widened detection, so that a PowerShell 7 copy installed as a .NET global tool, by an MSI without PATH, or from the Microsoft Store was recognized. The switch of primary shell away from Bash was conditional: it applied only when the PowerShell tool is enabled.